An angel investor tracking AI startups types the names he knows from their websites, and a few of them find nothing. The funding-digest skill in the S&P Global plugin (Anthropic's anthropics/financial-services repository) notes that brand names usually resolve in S&P Global, but some need the legal entity name, because the identifier system resolves names to legal entities.

A common pattern runs from "[Brand] AI" to "[Legal Name], Inc." The skill gives three cases:

- Together AI is "Together Computer, Inc."
- Character.ai is "Character Technologies, Inc."
- Runway ML is "Runway AI, Inc."

Known mismatches are collected in the alias table in `references/sector-seeds.md`. When a brand name returns an empty result from `get_rounds_of_funding_from_identifiers`, the skill's fallback is to retry with the legal name or the `company_id`.